**Moving high-volume traffic from Claude Sonnet 5.5 to Claude Sonnet 5.6**

Shift a large workload to Claude Sonnet 5.6 in stages instead of all at once. On the Claude API, the two models draw on the same rate limits, custom ones included, so the limits set for Claude Sonnet 5.5 also cover the newer model. What they don't have in common is the constraint on traffic growth. That one is the ramp limit, and Claude Sonnet 5.6's is separate.